**I'm new to this. Do Tres Finance ERP rules force me to keep realized gains and realized losses in two different accounts?**

They don't. Rules do have separate `gain_account` and `loss_account` fields, but the tres-erp-rule-suggestions skill in the TRES Finance plugin notes that gain and loss can be one account. According to the skill, users may prefer a single combined Realized Gain/Loss account over a separate gain account and loss account, and such a combined account is typically of type `other_expense`. Because the choice depends on the user's preference, the skill instructs Claude to always ask about it during gap analysis.